**All I have on disk is the archive from our original install of self-hosted Claude Managed Agents, a few releases old. Can I run the GKE sandbox move to Agent Sandbox `v1beta1` from that?**

That archive won't do. Before the sandboxes move, the server must already run the latest release. You need the archive of that release, and its images must be pushed to your registry. The sandbox chart upgrade is run from that archive's top directory.

Each environment's sandbox values file, `cma-values.yaml`, also has to agree with the server. Open every one and make two checks:

- Any `image.tag` or `image.references` must match the server's release.
- If `gke.sandboxAPIVersion` was set, remove it.